While reviewing a pull request for a fitness studio's class-streaming site, Lena finds that a junior colleague has placed the app's Zoom credentials in the front-end code so that the browser can reach Zoom directly. She wants a clear rule to cite in her review comment.

The Zoom plugin for Claude gives one in the preflight runbook of its `general` skill, under "Confirm Required Credentials": "Keep credential storage server-side; only expose short-lived tokens to clients."

The rule has two halves. The credentials for the Zoom integration are stored on the server. A client, here the browser, receives only tokens that expire after a short time. Lena asks her colleague to move the credentials to the studio's backend and to change the page so that it gets nothing more than a short-lived token.